Mei is a graduate student building an agent that works through a lab's equipment requests. She has set up her tools and her prompt, and now she wants to watch the agent advance step by step instead of seeing only a final result.

The object returned by `client.beta.messages.tool_runner(...)` in the Anthropic Python SDK, a beta helper for tool use, is iterable. Looping over it with `for message in runner:` drives the agentic tool-use loop, and each pass yields one Claude message for that turn. The Claude Cookbook compaction tutorial (November 24, 2025, SDK 0.74.1 or later) uses this pattern to count turns:

```python
runner = client.beta.messages.tool_runner(
    model="claude-sonnet-4-6",
    max_tokens=4096,
    tools=tools,
    messages=messages,
)

turn_count = 0
for message in runner:
    turn_count += 1
    print(f"Turn {turn_count:2d}")
```

Here `client` is `anthropic.Anthropic()`, `tools` is a list of `@beta_tool` functions, and `messages` holds her opening user prompt.